**Runbook: quarterly memory cleanup for a long-running agent**

This procedure is for an agent in Claude Managed Agents that has been saving notes to a memory store for months. It relies on dreams, a research-preview feature of the Claude API in which Claude reads the store alongside earlier session transcripts and produces a reorganized one.

1. **Confirm that a dream fits the problem.** Look for the same note saved several times, entries that disagree, and facts that are out of date. These build up because an agent's writes are local and incremental. A dream merges the repeats, swaps stale or contradicted entries for the latest value, and surfaces new insights.

2. **Start the dream against the current store.** The input store is never modified. The workflow clones it and delivers the result as a separate output memory store.

3. **Wait before recording the output store ID.** The ID appears in the dream's `outputs` array (`Outputs` in C# and Go) shortly after the status turns to `running`, when cloning has finished. If the array is empty on a running dream, check again later, because a brief empty period is expected.

4. **Review the result once the status is `completed`.** Compare the output store with the original.

5. **Repair individual mistakes by hand.** When one memory is wrong, edit it in the output store with the Memory Stores API. Rerunning the dream with that correction in `instructions` generally changes nothing, since the pipeline synthesizes from its inputs and does not edit lines.

6. **Keep or discard.** If the output is good, attach it to future sessions. If it is not, discard it, and the original store remains exactly as it was.